**`POST /v1/messages` with a beta enabled: the four headers**

`POST /v1/messages`, sent as raw HTTP to the Claude API with a beta (experimental) feature switched on, carries four headers: `Authorization` with the API key as a bearer token, `anthropic-version`, `anthropic-beta` and `content-type`.

```http
POST /v1/messages
Authorization: Bearer YOUR_API_KEY
anthropic-version: 2026-10-21
anthropic-beta: BETA_FEATURE_NAME
content-type: application/json
```

`BETA_FEATURE_NAME` is a placeholder. The real value is the exact beta name given in the documentation of the feature being enabled.